The marketing lead of a sandbox company has two drafts for a launch. One renames the feature "Claude Code Cloudbox" and puts Anthropic's logo beside the company's own. The other keeps the name "Cloudbox" with a sentence below it: "Comes with Claude Code preinstalled."

Only the second draft works. A company may state accurately, in plain text, that its product runs Claude Code or has Claude Code preinstalled. It can't put the Claude Code or Anthropic names or logos into its own product, feature, or company name, or into its own logo. It also can't use them in any way that suggests Anthropic built the product, endorses it, or is partnered with it.

Should she want to use Anthropic's names or logos in some other way, Anthropic's Trademark Guidelines (https://www.anthropic.com/legal/trademark-guidelines) govern that use, and she needs Anthropic's written permission.